# Review of a draft install runbook for Claude Desktop on 3P

The draft below covers a mixed fleet getting Claude Desktop on third-party (3P), the Claude Desktop app with a managed third-party inference configuration.

```
1. Use one readiness check download on all machines.
2. Macs (standard accounts): have users install the .dmg.
3. Windows: push the x64 .msix everywhere.
4. Linux: drop any machine that prints Result: NOT SUPPORTED.
5. Network and security tools: no changes.
```

**Line 1.** The readiness check, which tests whether a device can run the virtual machine Claude uses for tasks, comes in five downloads: macOS (universal), Windows arm64, Windows x64, Linux arm64 and Linux x64. State the pass message as well: opening the program on a ready device reports **This computer is ready for Claude's workspace**.

**Line 2.** The `.dmg` from claude.com/download is installed by dragging **Claude.app** to Applications. For Macs with standard user accounts, deploy the `.pkg` (Claude PKG) with your MDM.

**Line 3.** The `.msix` package has separate x64 and arm64 builds, so Arm devices need their own. Both support per-machine provisioning for enterprise deployment, and installing the package requires administrator rights.

**Line 4.** This rule discards machines too soon. The check prints `Result: NOT SUPPORTED` until the QEMU and UEFI firmware packages are present, and `apt install claude-desktop` installs them by default. Note too that Linux is in beta and that the app is a `.deb` installed with `apt` from Anthropic's repository.

**Line 5.** Two cases are missing. Devices with no route to `downloads.claude.ai` need offline installation, and devices with binary-authorization or EDR (endpoint detection and response) software need Claude Desktop's programs allowed.